**`$.state` values under `plugin: "engine"`**

`plugin: "engine"` is where a mod (plugin code extending Claude Code) finds a set of read-only `$.state` values. Claude Code 2.1.333 added them on November 30, 2026. They cover the permission mode and rules, MCP servers, terminal focus and the loaded plugins. A mod can read these values but cannot write them.

```
plugin: "engine"
```